**Workspaces first, access last**

When an Amazon S3 bucket that you own should no longer serve your Claude Platform workspaces, revoking Anthropic's access is the final move. Begin by removing the bucket from every workspace, then retain it through the draining period that follows. Expect a side effect: any workspace whose Sealed Safety Data no longer goes to your bucket drops out of the feature that the bucket supported, Enterprise Frontier Safeguards (EFS, beta).